**Q: Claude Desktop on 3P, tool search on. What exactly changes in the requests my gateway receives?**

Three things are added, and together they make up the tool-search request shape:

* The value `tool-search-tool-2025-10-19` in the `anthropic-beta` header
* Deferred tool loading
* `tool_reference` content blocks

MCP tool search is the feature that loads MCP tool schemas on demand instead of placing all of them in the context window, and Claude Desktop on 3P (third-party deployments) sessions send this shape whenever it is on. Your LLM gateway needs to accept it. A refusal with HTTP 400 or 422 makes the session resend without tool search, while any other refusal status makes each message fail until you set `toolSearchEnabled` to `false` and users quit and reopen Claude Desktop.